**Does somebody have to hand out every single seat by hand in Claude for Government? I thought that was the only way.**

Manual assignment is one of two ways. An organization's owner can assign seats, since the Owner role manages the organization's users, seats, and settings, and seats in Claude for Government can also be assigned automatically.

A seat is what lets a person send messages to Claude, and its tier sets how much usage they get and which Claude models they may use. If your Account tab shows "No seat assigned," ask your organization's owner to assign you one. An owner with no seat can assign their own under Admin → Users.